The MCP prompt system, part of the Model Context Protocol, draws a clean line between two responsibilities. Prompt logic is defined on the MCP server, while execution is handled by the MCP client and Claude. Because of this separation, it is easy to create sophisticated, multi-step workflows that users trigger with simple commands, such as selecting "format" in the CLI of the Claude Academy course's example client.